Overlapping elements in a Google Slides deck can be flagged by Claude, which can also edit the user's current selection and build slides from the user's own slides layout. These three abilities come with Claude for Google Slides, the Slides portion of the beta add-on that Anthropic calls Claude for Google Workspace.